**A teammate says the `hosts` field from `claude plugin validate --json` is the full list of servers a Claude Code plugin can contact. Can we treat it that way?**

No. A plugin can reach hosts that the field doesn't list, so it isn't a complete inventory.

The `hosts` field is a top-level part of the JSON report and requires Claude Code v2.1.328 or later. It gives the `named` hosts, plus the `unread` parts of the plugin that could reach other hosts. A value of `null` means the run couldn't list them, which is different from the plugin having none.

```bash
claude plugin validate ./my-plugin --json
```